**New to this: when Claude opens a pull request from Slack, who gets to approve it? Could Claude sign off on its own work?**

Claude can't approve a pull request that it opened. With Claude Tag, the pull request is authored by the Claude GitHub App and lands in the review queue like any other. The person who asked for it is able to approve it, so a requester can hand off a change and then approve the result.

If your team wants another reviewer involved, you can require a second approval on Claude's pull requests, which is a separate step to set up. Merging is a different question from approving: restricting who can merge takes branch protection rules, which apply to Claude too.